A strip, in Claude's preserved thinking, is the removal of thinking blocks from a conversation's history, for example after the API refuses them with a 400 because earlier content was edited. The strip has to be deterministic and recorded. If it is not, the harness sends the refused blocks again on the next turn and that request fails too. The failure then repeats on every turn for the rest of the conversation.